**`/tui classic` in Claude Code**

`/tui classic` refers to Claude Code's non-fullscreen renderer, the terminal display that doesn't use fullscreen mode. Claude Code 2.1.327 (November 17, 2026) introduced `classic` as the name for that renderer. The release did not remove the earlier spelling: `/tui default` still worked alongside the new name.

```
/tui classic
/tui default
```